Buyers using a procurement helper rarely paste links. They write things like "check the vendor's pricing page" or "read that library's README," and the developer finds that his assistant, which has only the web fetch tool, has no address to open.

Web fetch retrieves the full content of webpages and PDFs on the Claude API, but only from URLs that have already appeared in the conversation. When a user names a particular article, README, pricing page or documentation section and gives no URL, Claude can still fetch it on one condition: the web search tool must be enabled as well. Claude then locates the page through search, and the URL in the search results becomes one it may fetch.

The fix is to enable web search in the same Messages API request as the `web_fetch` tool, so that both are available whenever a buyer names a resource without linking it.